A developer building an appointment scheduler for hair salons added up the tokens in her messages and tool definitions by hand. Her total keeps landing a few hundred tokens below what she is billed.

The gap fits a prompt she never wrote. Whenever a Claude API request uses `tools`, the API automatically includes a special system prompt that enables tool use. Its tokens are added to the normal input and output tokens when the request's cost is calculated.

Two things set its size: the model, and the `tool_choice` setting, with one count for `auto` or `none` and another for `any` or `tool`. On Claude Opus 5, for instance, it is 286 tokens versus 406. Those counts assume at least one tool is provided. A request with no `tools` and a tool choice of `none` uses 0 additional system prompt tokens.